Tracing when an agent was stopped in a Claude Managed Agents session can turn up an event whose ID is blank. That is a known trait of the current implementation for interrupts, the `user.interrupt` events. To place one in the timeline, combine two clues: the IDs of its neighboring events and its own `processed_at` time. If the session had already paused at its spending budget when the interrupt went out, skip the search, because the platform never stored that event.